**`model`, `archived_at` and `resource_arn` in List Agent Versions (Amazon Bedrock)**

`model` is an object, not a bare string, in the example response of List Agent Versions, a beta Managed Agents endpoint of the Claude API on Amazon Bedrock. It has an `id` field, shown with the value `us.anthropic.claude-sonnet-5-5`. The same example agent version shows null for both `archived_at` and `resource_arn`. This excerpt holds those three fields:

```json
{
  "archived_at": null,
  "model": {
    "id": "us.anthropic.claude-sonnet-5-5"
  },
  "resource_arn": null
}
```